**Aren't all Compliance API activities queryable within a minute? A `ccr_session_deleted` entry just turned up carrying a timestamp from two days ago.**

This type is one of the exceptions to the 1-minute availability. A `ccr_session_deleted` activity records the deletion of a session in the cloud, and it can reach the Activity Feed hours or days after the Compliance API or your organization's retention policy deletes the session's chat. Its `created_at` is the time of the deletion, which explains the older timestamp.

To collect these entries, query older time windows again, for example with the `created_at.gte` filter set further back. Deduplicate on `id`, since the repeated windows return activities that you have already stored.